A research analyst uses a tool in Claude Code that fetches reports as PDFs and spreadsheets, and the conversation used to fill with long runs of encoded characters. Claude Code 2.1.69 improved how binary content from MCP tools is handled. When such a tool returns a PDF, an Office document or audio, the decoded bytes are now saved to disk with the correct file extension. Before this release, the raw base64 text was dumped into the conversation context. Her reports therefore end up as files on disk. The same release applied a related change to WebFetch, the tool that retrieves web content: it also saves binary responses alongside its summary.